Resume Generator, a Claude Agent SDK demo from the anthropics/claude-agent-sdk-demos repository, does its own research before it writes a resume. It uses web search to learn about the person whose name it is given. The kinds of sources it draws on are LinkedIn, company pages, news and GitHub.